**The `source_type` value `"scim"` on a Claude Enterprise group**

A group carrying this value was provisioned by the organization's identity provider:

```json
"source_type": "scim"
```

The provider owns both the group's name and its membership. As a result, the Admin API can neither rename the group nor add or remove its members, even with a key holding `write:rbac_groups`. Make such edits, including taking a single person out, in the identity provider.